**How to keep a privacy-legal practice profile current**

The `cold-start-interview` skill of the `privacy-legal` plugin (Privacy Counsel Plugin, in Anthropic's `claude-for-legal` repository) writes its "Privacy & Data Protection Practice Profile" to `~/.claude/plugins/config/claude-for-legal/privacy-legal/CLAUDE.md`. Different changes call for different updates.

**When the privacy policy changes.** "Privacy policy commitments" holds what was extracted from the company's policy: data categories, stated purposes, retention commitments, named third-party disclosures, and user rights such as access, delete, port and correct. Edit those entries directly, or re-run setup to regenerate the profile:

```
/privacy-legal:cold-start-interview --redo
```

**When an integration is connected or disconnected.** Re-check status with:

```
/privacy-legal:cold-start-interview --check-integrations
```

Three integrations are tracked, and each has a fallback. The policy-monitor sweep mentioned below looks across saved outputs for places where practice has drifted from the written policy.

- Without document storage (Drive / SharePoint), outputs are saved locally and the policy-monitor sweep works in direct-query mode only.
- Without Slack, breach and triage notifications are delivered inline and are not posted.
- Without scheduled tasks, the sweep runs on demand only.

**When files move.** Open the profile and correct "Outputs". It records the folder for completed privacy impact assessments (PIAs), data processing agreement (DPA) reviews and triage results, the file naming convention, and the location and last-updated date of the published privacy policy. The date of the last policy-monitor sweep sits there too and is updated automatically.